`--check` and `--fix-qdf` are the qpdf options that the pdf skill's REFERENCE.md in Anthropic's anthropics/skills repository lists together as an attempt to repair a corrupted PDF structure. The wording is "attempt to repair", so it presents them as something to try. A third option, `--show-all-pages`, is listed for showing detailed PDF structure when debugging, with its output redirected into `structure.txt`.

```bash
qpdf --check input.pdf
qpdf --fix-qdf damaged.pdf repaired.pdf
qpdf --show-all-pages input.pdf > structure.txt
```